A company that sells a contract-drafting assistant to law firms runs its Claude traffic on Claude Platform on AWS. It has already been approved to offer Anthropic's safeguards program to the firms it serves, and its platform lead has spent a morning hunting for an access request form to fill in first.

No such request is required. On Claude Platform on AWS and on Claude Models on Google Cloud (Anthropic managed), an approved company doesn't need to request access to Enterprise Frontier Safeguards (EFS), the safeguards offering that a company can extend to its own customers. The exemption applies to companies that are already approved.

The lead can move directly to setup. An admin accepts the EFS terms through the Verification Portal, reached from the Console's Grants or Programs page, and the company then asks its Anthropic account team for the remaining steps.